**Briefing: the Zoom plugin's Video Management endpoint inventory**

Anthropic's knowledge-work-plugins repository on GitHub contains a partner-built Zoom plugin, a Claude plugin for planning, building and debugging Zoom integrations. Its rest-api skill holds a reference file named `references/video-management.md`. The file calls itself the authoritative endpoint inventory for the Zoom Video Management API, and it mirrors the official Zoom API Hub OpenAPI document for that product area.

Two addresses anchor the inventory. The canonical OpenAPI JSON is at https://developers.zoom.us/api-hub/video-management/methods/endpoints.json, and the base URL for the API is `https://api.zoom.us/v2`. For authentication details the file points to a sibling reference, `authentication.md`.

The inventory counts 25 endpoint operations, where an operation is one HTTP method on one path. They are spread over 11 path templates and grouped under 5 tags:

| Tag | Operations |
|---|---|
| Channels | 6 |
| files | 1 |
| Permissions | 4 |
| Playlists | 7 |
| Videos | 7 |

Playlists and Videos are the largest groups, and the lowercase files tag is the smallest.

The file also sets out how it should be used. Its methods and paths are generated from the official Zoom API Hub `paths` object, and its purpose is endpoint discovery and inventory. The rest-api skill has a separate `../examples/` directory, which is for orchestration patterns. That directory is not the canonical source of path names, so a developer who needs the exact spelling of a Video Management path looks in the inventory.